**What a listener's handler receives**

The email-agent demo in the anthropics/claude-agent-sdk-demos repository uses listeners, which are event-driven TypeScript files. Each file exports a `config` object that names the event to watch and an async `handler` that runs when the event fires. The handler's second argument is a `ListenerContext`, the object that sends notifications and acts on mail. The first argument depends on the event, so the handler's signature follows from the value of `config.event`.

| Event | Fires when | First argument |
|---|---|---|
| `email_starred` | an email is starred | `Email` |
| `email_archived` | an email is archived | `Email` |
| `email_labeled` | a label is added to an email | `{ email: Email, label: string }` |
| `scheduled_time` | a specified, cron-based time arrives | `{ timestamp: Date, cron?: string }` |

Starring and archiving are the simple cases, because the message itself is passed in. The demo's `starred_follow_up` listener lowercases `email.from` and stops unless the address contains "boss" or "client". If it matches, the listener raises a notification with `priority: "high"`. The `track_archived` listener keeps a quieter record, sending a `priority: "low"` notice only when the archived message's `from` field includes "important-sender.com".

Labeling wraps the message in an object. A handler that names its first parameter `data` finds the message at `data.email` and the newly added label at `data.label`.

Scheduled listeners get no `Email` at all, since a clock triggers them and no message is involved. Their payload holds a `timestamp` of type `Date` and an optional `cron` string.